To keep sessions from hanging indefinitely, Claude Code 2.1.79 put a timeout of 2 minutes on each attempt of the non-streaming API fallback. A second change in that release serves users with several plugin seed directories: they can list all of them in one value, joined by `:` on Unix or `;` on Windows (the platform path delimiter), in the variable `CLAUDE_CODE_PLUGIN_SEED_DIR`.